Three colleagues have each pointed Marcus to a different collection of Claude Code plugins. One lives on GitHub, one is a JSON file on a web server, and one is a folder on his own disk. He assumes each needs its own procedure.

A single shell command handles all of them. A marketplace is a place that Claude Code installs plugins from, and `claude plugin marketplace add <source> [options]` adds one from a GitHub repository, a git URL, a hosted `marketplace.json`, or a local path, then declares it in a settings file. Marcus doesn't have to name the kind of source: the form of `<source>` decides the source type and how Claude Code fetches the marketplace.

```bash
claude plugin marketplace add your-org/your-marketplace
claude plugin marketplace add https://example.com/marketplace.json
claude plugin marketplace add ./my-marketplace
```

The first is cloned from GitHub, the second is fetched as a `marketplace.json`, and the third is read in place.